**Should I file a second ticket with Claude support to get noticed?**

*No reply yet on my Console issue. In my experience, submitting a fresh request bumps you up. Worth doing here?*

No, don't open another request for the same problem. For Claude and Console accounts, Anthropic asks you to keep one conversation per issue, because a second request creates a duplicate that has to be triaged again, and that usually delays the answer instead of speeding it up. If you're still waiting, go back to the conversation you already started and reply there. Keep in mind that Anthropic support is asynchronous: a specialist investigates and answers in that same conversation, and response times depend on your plan and on how severe the issue is.